`Items` is the property of an Anthropic C# SDK list page that exposes the results on that page and no others. On the `ModelListPage` obtained by awaiting `client.Models.List()` for the Claude API, a `foreach` over `Items` therefore ends after a single page. Covering all pages calls for `page.Paginate()`, consumed with `await foreach`.

```csharp
var page = await client.Models.List();

foreach (var m in page.Items) { Console.WriteLine(m); }              // one page
await foreach (var m in page.Paginate()) { Console.WriteLine(m); }   // every page
```